**Q: I put `plugin.json` at the top of my plugin folder, right next to everything else. That's where Claude Code looks for it, isn't it?**

No. The manifest, which is the `plugin.json` file that configures a Claude Code plugin, has one required path relative to the plugin root:

```
.claude-plugin/plugin.json
```

Create a `.claude-plugin/` directory at the root of the plugin and move the file into it. The manifest reference in the plugin-structure skill of Anthropic's plugin-dev plugin says the manifest MUST be in that directory, and it warns that Claude Code will not recognize plugins without this file in the correct location. A `plugin.json` sitting directly in the plugin root does not meet that requirement.